The cash-flow-snapshot skill in Anthropic's Small Business plugin can run on Shopify alone, since for a commerce business Shopify is often the largest inflow. It takes orders through `list-orders` as the inflow and adds payout timing. Reading payouts may fail because the connector's scopes exclude Shopify Payments. If that happens, the skill tells Claude to ask the owner for their payout schedule and model from it, and never to infer a lag.